**Q: If I collapse my orchestrator and specialists into one agent, what does the loop look like?**

Anthropic's article "Building agents: When to fold subagents into your main agent loop" (Diane Sarkis, October 22, 2026) suggests one model and one context window running an open-ended tool loop. Limits such as turn and cost budgets and write gates are set in the harness, the code that runs the loop. On each turn the model emits a batch of tool calls. The harness runs them in parallel and returns the raw results to the same model, which then chooses another batch, a question to the user, or an answer. The loop stops when the model answers or hits a budget. Optionally, a goal or verifier check runs after the answer.